**Member FAQ: Claude Code models in a Claude Enterprise organization**

**Why does the model I saved with `/model` disappear in new sessions?**
Your admins may have set an organization default model (Claude Code v2.1.196 or later, sessions authenticated with the Anthropic API) and configured it to override user selection. In that mode it outranks the `model` value in your user, project and local settings. Your `/model` choice lasts for the current session, and the default returns afterward. When the two differ, `/model` displays `Your organization's default (<model>) applies on restart`.

**Can I still start on another model when override is on?**
In the terminal, yes. A new session starts on the model set by the `--model` flag, the `ANTHROPIC_MODEL` environment variable, managed settings or `--settings`.

**I used `--model` and got a different model anyway. Why?**
That points to an organization model restriction (v2.1.187 or later), meaning an admin disabled the model in the claude.ai admin console. Naming a restricted model with `--model`, `ANTHROPIC_MODEL` or the `model` setting prints `Model "<name>" is restricted by your organization's settings. Using <model> instead.` The session opens on an allowed model. Restricted models are also left out of the `/model` picker.

**The Default row now shows another family. Where did my usual model go?**
When the organization default comes from a different model family than your account type's usual default, Claude Code v2.1.199 and later keeps a separate picker row for the usual family, which you can select for a session. In v2.1.196, v2.1.197 and v2.1.198 that row is missing, so update Claude Code to get it.